The dcf-model skill in Anthropic's anthropics/financial-services repository specifies how its three sensitivity tables are implemented. They are simple 2D grids and do not use Excel's "Data Table" feature. Every cell holds a formula, and that formula must carry out a full discounted cash flow (DCF) recalculation for the particular combination of assumptions it represents. The skill calls for populating all 75 cells programmatically using openpyxl, the Python tool it uses to generate standalone .xlsx files.